A game developer named Theo made an empty `objects` folder for future 3D models while Claude was running shell commands in the same project. The folder vanished, so he made it again, and it vanished a second time.

Theo has Bash sandboxing turned on in Claude Code, which confines Claude's shell commands to a sandbox. After a sandboxed command ends, Claude Code can delete a new file, link, or empty folder named `HEAD`, `objects`, or `refs`, even one the user made. The fix has two steps, in this order:

1. Close the Claude Code sessions in the folder that held the deleted entry.
2. Recreate the entry.

Those steps also restore a new `.git` file or an empty `.git` folder, which Claude Code can delete as well. An `objects` or `refs` folder with contents is a separate case, because it can be renamed instead.